A session-level override in Claude Managed Agents replaces the `model`, `system` or `tools` value that the session's agent object defines. These three settings are set on the agent, the persisted object created beforehand with `POST /v1/agents` and referenced by ID. The override is scoped to the single session that carries it and holds for that session only. The session still has to reference a pre-created agent.